"We'd like to discuss before considering further steps" is how a cease-and-desist letter describes consequences when the sender's enforcement posture is conservative. One step firmer, a measured posture uses "we reserve all rights." At the aggressive end, the letter names the relief being threatened, namely an injunction, attorneys' fees and statutory damages under 15 U.S.C. §1117 / 17 U.S.C. §504. Claude is told to make this match by the drafting rule "Consequence language matches posture" in the `cease-desist` skill of the ip-legal plugin, part of Anthropic's claude-for-legal repository.